**Q: What's a skill in Claude Code, and does installing one fill up my context?**

A: A skill is a folder of instructions, scripts and resources that lives in `.claude/skills/` and that Claude loads dynamically. Each one has a `SKILL.md` file with a name, a description and a body. Anthropic recommends skills for procedural workflows such as deploy or release checklists.

The context cost is low. At session start, Claude Code loads only the name and description. The full body loads when the skill is invoked, which happens either through a slash command such as `/code-review` or by auto-matching the task.